**Q: Java SDK, beta message. How do I get the refusal category?**

Go through the stop details union in two steps. Since version 3.27.0 of the Anthropic Java SDK (2026-12-22), `stopDetails()` on a beta message returns `BetaStopDetails`, a union of several stop detail types. Select the refusal variant first, then read its category:

```java
message.stopDetails().flatMap(BetaStopDetails::refusal).flatMap(BetaRefusalStopDetails::category)
```

`BetaStopDetails::refusal` picks out the refusal case, and `BetaRefusalStopDetails::category` reads the category from it. This form applies to beta messages on 3.27.0 and later. If a library compiled against an earlier SDK version reads `stopDetails()` on a beta message, rebuild it, or it can throw `ClassCastException`.